# Two-Step Verification for Claude Accounts

Two-step verification by text message adds a second check to a Claude sign-in. The user first signs in with email, Google, or Apple. Claude then texts a six-digit code to the user's phone, and entering that code confirms the user's identity. The feature helps protect the account if someone else gains access to its email, because the sign-in also depends on the texted code.

## Who can use it

The feature is offered on the Free, Pro, Max, Ultra, and Team plans. Two groups can't set it up: users in an organization on the Enterprise plan, and users whose organization requires single sign-on (SSO) for their email domain. Someone in either group who tries anyway sees a message explaining this after clicking "Text me a code."

## When the code is requested

Once the feature is on, every sign-in through email, Google, or Apple leads to a screen titled "Confirm it's you." The user types the texted code there and clicks "Continue." This applies in Claude Desktop, Claude Mobile, and the Claude Console too. A sign-in that goes through an organization's SSO is different, since it doesn't ask for a texted code.

## A similar-looking step

People who create a Claude account complete a phone verification at that time. That step and two-step verification by text message are separate things, even though both involve a phone number. Two-step verification has its own setting, which the user turns on from claude.ai in a web browser.